Over several months, a research software engineer named Ingrid has piled skills into Claude Code and suspects many are taking up room without being used. She has also written instructions for her subagents that are too long to pass on the command line.

Claude Code 2.1.261 added something for each problem. To find what to remove, she runs this command in a session:

```
/skill-doctor
```

It shows which loaded skills go unused and what they cost in context, so that she can prune them.

For the long instructions, the release added the `--append-subagent-system-prompt-file` flag. It reads the subagent system prompt from a file and is intended for prompts too large to pass on the command line. Ingrid saves her text in a file and supplies that file through the flag.